If the list of effort levels in Claude Code grows or shrinks after you switch models, the reason can be that your organization sets a separate maximum for each model. Holding more than one custom role also matters: where two or more of your roles give access to one model, the most permissive maximum among them is the one you get. Both behaviors come from organization effort limits, which admins on Claude Enterprise plans configure per role and per model.